A reviewer who wants every flagged cell listed on its own row opens the `Flags` sheet. Counts, the flagged columns and a reminder to verify appear on `_summary`, while the definitions of the columns, taken from `.review-schema.yaml`, sit on `_schema`. The main grid itself is `Review`. Together these four sheets make up the Google Sheets workbook specified for the tabular-review skill in Anthropic's corporate-legal plugin.